Kwame is a freelance automation consultant who assembles dozens of workflows for clients by hand. He would like a figure for how much time a chat assistant could save him on a first draft.

The Claude customer case study on n8n gives one for the AI Workflow Builder, n8n's chat interface powered by Claude. The first generation of a workflow typically takes three minutes, compared with the usual 10-30 minutes needed to build one manually. The user describes what to automate, and Claude works out which pieces to assemble and how.

The three minutes refer to the first generation and not to a finished result. The same case study says the builder delivers roughly 80% of a target workflow without manual assembly, so Kwame would still handle the final refinements himself.